The improved description in the Agent Skills CSV example differs from the original `description: Process CSV files.` in two ways. It is more specific about what the skill does, naming summary statistics, derived columns, charts and cleaning of messy data. It is also broader about when the skill applies, covering CSV, TSV and Excel files and including requests in which the user never explicitly says "CSV" or "analysis."